**Server tools already ran before the refusal. How should I retry?**

*My Claude Messages API request ran server tools, then got refused partway. `stop_details` has a credit token and `fallback_has_prefill_claim` is `true`. Can I restart from scratch with the token?*

No. With server tools already run and `fallback_has_prefill_claim` set to `true`, the fallback credit token (beta, `fallback-credit-2026-07-01`) is good only for a retry that continues the partial response. To continue, append the refused `content` as a single assistant message at the end of the conversation, omitting tool calls that have no result and trimming trailing whitespace. The fallback model picks up from that point without repeating the server tools that finished.

Starting over has a cost as well: any retry that doesn't continue the response can run those tools a second time and bill you for them again.